**Worked example: a gift request under `search-discovery`**

This hypothetical request shows what the `search-discovery` skill in Anthropic's `anthropics/commerce-agents` repository asks of the shopping agent when an item is for someone else. A customer writes: "I need a birthday present for my niece. She's five and loves drawing."

*Establishing the recipient.* The skill allows three places to find the recipient's age, interests and the budget: the request, the profile the agent was given, or a recall result (a retrieved saved fact) about this recipient. Here the request supplies the age and the interest. Suppose a saved fact says the customer's son likes building sets. It concerns a different person, so it does not transfer to the niece.

*Screening by attributes.* Suppose one candidate carries an age marking above five. The skill tells the agent to read that marking against the recipient's age and gives two acceptable outcomes: leave the item off, or show it with the mismatch stated. Other practicalities that the attributes carry, such as sizing, batteries or noise, are raised where they matter for this recipient.

*Shaping the set.* Where a spread helps, the list should include one dependable pick, one meant to delight and one that costs less.

*Presenting it.* The options are shown in `present_products`, between three and six of them, led by the recommendation. Every pick has a `reason` of one clause that names a constraint the customer gave, for instance that the item suits a five-year-old who draws. If the delightful pick and the cheaper one differ in a way that matters, the reply text names that trade-off.